Claude Desktop, when it moves a local Claude Cowork project (one created from a folder on the computer) to the Claude account, carries over the project's name, description, and instructions, including any Google Drive links. A copy of the project's memory moves too, if memory is on for the account. For a local project linked to a project in Claude, the description and instructions go into that linked project instead. The move happens on Pro, Max, and Ultra plans, and on Team and Enterprise plans once Chat and Cowork unified is on for the user.